Why does a `minimum` constraint still get checked in some Claude applications when structured outputs don't support it? The check happens on the client. The Claude Python and TypeScript SDKs strip unsupported constraints out of the schema before it goes to the API and then validate those constraints themselves. That automatic handling applies when the schema comes from a Pydantic model or a Zod schema. Writing the JSON schema by hand in `output_config` bypasses it, and the schema travels exactly as written, unsupported keywords included.